`ant apply agents environments` creates the resources for the Slack × Claude Managed Agents quickstart in anthropics/claude-quickstarts.

```bash
ant apply agents environments
```

The command shows a plan, creates the agent and its environment once the user approves, and records their IDs in `claude-lock.json`. The bridge, which is the server linking Slack to the agent, reads those IDs in `src/resources.ts`. Where the lockfile has no entry, `src/resources.ts` falls back to `CLAUDE_*_ID`.